Among the tools of the LetsBot connector for Claude are three that deal with messages already in a conversation: `reply_to_message`, `send_reaction` and `forward_message`. The first two respond to a message, with a reply or with a reaction, and the third passes a message on. LetsBot, the service behind the connector, is a WhatsApp Business management platform.